The Go backend of a farm-management platform reads its Claude model ID from a configuration file that several teams edit. To decide whether long advisory chats can be summarized on request, the maintainer keeps a hand-typed list of model names, and the list keeps going stale.

The feature in question is on-demand compaction, a beta in which the application sends `"compaction": {"type": "summarize"}` and Claude returns a summary block instead of a reply. It works only on models that support it, and the Claude API reports that support itself. The service can call the Models API with the `compact-2026-09-04` beta header and read the model's `capabilities.compaction` field. In the Go and C# SDKs, that field is spelled `Capabilities.Compaction`. Checking it for the configured model before sending a compaction request replaces the manual list.